**Troubleshooting `pause_turn` continuations in the Claude Messages API**

The stop reason `pause_turn` tells you that a turn using server tools, such as code execution or web search, reached the iteration limit of the server-side loop and needs another request to finish. Three problems can show up when you continue such a turn. Snippets use the Anthropic Python SDK.

**Files created earlier in the turn have disappeared.**
The paused response included a `container`, and the follow-up request did not reference it. When the ID is absent, the API begins a new container and the earlier files are gone. Save the ID and pass it in the `container` parameter of the next `client.messages.create` call:

```python
if response.container:
    container_id = response.container.id
# next call: container=container_id
```

**The answer shown to the user seems to begin midway.**
Your code is probably displaying only the response that ended the loop. After a turn has paused and been continued, the final response covers just its closing part. Store each paused response along with the last one. You need the full set both for presenting the whole turn and for continuing the conversation afterward.

**The continuation request fails with HTTP 400.**
Check whether the request enables Resumable Messages, a beta feature that lets one turn span several requests. With it on, a paused turn is continued using the resumption token from the `pause_turn` response, and a continuation lacking that token can be rejected with a 400. This is a failed request and not a stop reason, so it will not appear in `response.stop_reason`. In Python, catch `anthropic.APIStatusError as e` around the call and inspect `e.status_code`, the same place where you would detect 429 for a rate limit or 500 for a server error.